# The gap inventory in the Claude Code Migration Kit

Anthropic's Claude Code Migration Kit, a set of prompts, templates and scripts for large-scale language migrations with Claude Code, builds an artifact called the gap inventory before any code is migrated. The prompt that produces it is `prompts/02-gap-inventory.md`. It belongs to Step 1 and has one prerequisite: a draft RULEBOOK.md must already be committed. The order matters because the inventory records what the rulebook's defaults won't cover.

A gap is something the target language demands that the original language let developers keep in their heads. The person running the migration names it through the `[name your gap]` placeholder. Listed examples are ownership and lifetimes when moving to Rust, interface contracts, nullability when moving to TypeScript strict, and error propagation. A second placeholder, `[reviewer model]`, is filled from the Model plan signed off at the feasibility gate.

The inventory is one flat table. Implementers grep it before translating a file, and nobody is expected to read it from top to bottom. Each site where the gap appears gets one row, with columns defined by `templates/inventory.tsv`:

- file
- symbol
- source construct
- classification
- the answer, meaning the target translation
- the evidence
- the status

Completeness is settled by a list made at the start. The prompt tells Claude to open with a sweep that enumerates every site where the gap appears, "by grep and script, not judgment", and to write that list to a file along with a count. The list is the definition of done: the inventory is complete when every site on it has a row, and not before.